**Dynamic context injection in Claude Code skills**

Dynamic context injection is a Claude Code skill feature that brings live data into a skill before it runs. The syntax is an exclamation mark followed by a shell command enclosed in backticks. The skills reference of the claude-code-setup plugin (anthropics/claude-plugins-official) demonstrates it with two git commands, one for the current branch and one for the working-tree status:

```yaml
## Current State
- Branch: !`git branch --show-current`
- Status: !`git status --short`
```